**Why Claude stays out of a Slack channel that has guests**

If nobody has changed the guest setting, Claude does not respond in a Slack channel that has guests in it. This is how Claude Tag (the @Claude integration for Slack, in beta on Team and Enterprise plans) behaves out of the box: guest channels are off limits completely, not partially. The behavior comes from the "Allow Claude to respond to guests" setting, whose default value is Restrict. Claude replies in such a channel only under Channel only or Allow.